A wedding-budget app gets schema-bound vendor lists from claude-opus-5-5. Its developer would like a newer model to catch refusals and must decide how to configure that.

Server-side fallback on Claude Platform (beta, header `server-side-fallback-2026-07-01`) adds rules when a request has a schema and the requested model is Claude 5.5 or earlier. A model later than Claude 5.5 is tried only if it is listed in `fallbacks`. With `fallbacks: "default"`, the API skips those models, so the refusal can stand.

Listing one has consequences. That attempt follows the listed model's own rules and, in rare cases, stops with `schema_enforcement_failed`, which the app should handle. The developer should also review the tools: if the request includes a strict server tool other than code execution, listing a model later than Claude 5.5 makes the API return a 400 error.